# Test plan: fault injection for a Managed Agents custom tool client

These tests target a Python client for Claude Managed Agents that executes custom tools through your `call_tool(name, input)` function. Each lists the behavior of the simple streaming loop (one stream, one `for` loop) and of the reference custom tool loop (`async`, with per-call state taken from the session's own events).

**Test 1: raise inside `call_tool`.** The simple loop halts. The reference loop catches the exception and reports it:

```python
try:
    text = await call_tool(call.name, call.input)
except Exception as error:
    text, is_error = f"Tool failed: {error}", True
```

**Test 2: make an event send fail.** The simple loop halts here as well. The reference loop retries after 10 seconds. It raises on 401 and 403, and it drops sends refused with a status under 500 other than 408, 409 or 429.

**Test 3: cut the stream mid-turn.** The simple loop has no recovery. The reference loop can reconnect, since the session's events hold the state of every call.

**Test 4: kill the process while a tool runs, then restart.** Only the reference loop resumes, and it runs that tool a second time. The test passes only if the repeat is harmless, so write tools that are safe to repeat.

**Test 5: interrupt while an approval prompt is open, then approve.** The interrupt has closed the call before the tool started, yet the simple loop executes the tool anyway. The reference loop handles this case.

**Test 6: start on a finished session.** The reference loop reads the history and exits immediately when the last turn is over. For this reason, every other reference-loop test must send its `user.message` before launching the loop.